**Seeing which tools a tool search returned**

To list the tools that a tool search returned in a Claude Messages API response, collect the `tool_name` of every `tool_reference` in the `tool_references` array. That array exists only on the success object, `tool_search_tool_search_result`. If the search reports an error, a `tool_search_tool_result_error` stands in its place. Both alternatives are delivered as the `content` of one block, which also carries a `tool_use_id` and is typed `tool_search_tool_result`.